**Q: My Claude Code plugin keeps growing, and the commands folder is turning into a long flat list. At what point is it worth splitting things up?**

The command-development reference in the plugin-dev plugin (anthropics/claude-plugins-official) puts the threshold at five: use namespaces when a plugin has 5 or more commands. A namespace is a subdirectory of the plugin's `commands/` directory, and its purpose is to group related commands logically.

In the reference's example, `security.md` and `style.md` go into `commands/review/`, while `staging.md` and `prod.md` go into `commands/deploy/`. Each subdirectory's name becomes the namespace, and `/help` then shows it in the command's label, as in `/prod (plugin:plugin-name:deploy)`.